A marketing agency spins up a separate area on Claude Platform for every client campaign. One morning its provisioning script fails with a `400` error and the message `Workspace limit reached`.

Those areas are workspaces, which separate API usage inside an organization, and the agency has hit the cap. By default an organization can have up to 1,000 of them. Two kinds are left out of the count: archived workspaces and the default workspace that every organization has.

The exclusion gives the agency a first remedy. Archiving the workspaces of finished campaigns takes them out of the total and makes room for new clients. If the agency really needs more than 1,000 active workspaces, it should contact its account team, since the figure is a default and the account team handles requests for more.